Lattice MCP is the connection that brings Lattice's performance-management context into Claude. In the words of Lattice's Claude marketplace listing, it "brings Lattice data into the flow of work, grounded in the same permissions customers already trust." The statement pairs two points: the data reaches people where they are working, and it rests on the permissions customers already rely on.